**Q: Quotes in a research synthesis: keep them or cut them? And do names go on them?**

Keep them, and leave the names off. Anthropic's product-management plugin includes a skill called synthesize-research, which turns interviews, surveys and feedback into structured insights, and it regards quotes as powerful evidence. It tells Claude to include them generously. For attribution, the skill asks for the participant type and not the participant's name. A remark from one interviewee would therefore be credited to the kind of participant who made it, for example a new user or an experienced user, rather than to the individual. The quotes that Claude extracts while processing the research are meant to be verbatim ones that illustrate important points.